**Q: Claude Fable 5.2, short idle gaps, three caching options. Which one measured cheapest?**

It depends on whether there are pauses at all. Anthropic's 20-issue triage job on Claude Fable 5.2 at `high` effort compared the 5-minute prompt cache, the 1-hour cache, and keep-alive (the 5-minute cache refreshed by `max_tokens: 0` requests). Per-session means at list prices, in USD and in that order:

- **No pauses:** $2.18, $2.66, $2.23. The plain 5-minute cache was lowest.
- **10% of turns paused 6 minutes:** $4.16, $2.82, $2.29. Keep-alive was lowest.
- **Every turn paused 6 minutes:** $20.36, $2.61, $2.50. Keep-alive was lowest again.

These results cover 6-minute gaps. With 45-minute pauses, the 1-hour cache was the cheapest setting on Claude Fable 5.2.